**Choosing the spoken language for Zoom Video SDK for Linux transcription**

Telling live transcription which language is being spoken takes two calls on the Live Transcription Helper (`trans` below, from `getLiveTranscriptionHelper()`). First, `getAvailableSpokenLanguages()` supplies an `IVideoSDKVector<ILiveTranscriptionLanguage*>*` of choices. Then one language is taken from it with `GetItem()`, its ID is read with `getLTTLanguageID()`, and that ID goes to `setSpokenLanguage()`. This sequence appears in the singleton-hierarchy guide of the partner-built Zoom plugin in anthropics/knowledge-work-plugins.

```cpp
IVideoSDKVector<ILiveTranscriptionLanguage*>* langs = trans->getAvailableSpokenLanguages();
trans->setSpokenLanguage(langs->GetItem(0)->getLTTLanguageID());
```